**Q: Zoom whiteboard file upload and download: which scopes?**

Uploading takes the write scope and downloading takes the read scope. The granular OAuth scopes reference in the partner-built Zoom plugin for Claude (in Anthropic's knowledge-work-plugins repository) pairs Zoom API endpoints with their fine-grained permission strings, and its Whiteboard "File" table has two rows:

| Endpoint | Scopes |
|---|---|
| Upload file for whiteboard import | `whiteboard:write:file`, `whiteboard:write:file:admin` |
| Download Imported Whiteboard File | `whiteboard:read:file`, `whiteboard:read:file:admin` |

Each endpoint is listed with a plain scope and an `:admin` form, so uploading a file for import uses `whiteboard:write:file` or its admin version, and fetching an imported file uses `whiteboard:read:file` or its admin version.